A product manager at a marketing software company has to choose a language model for long articles. General leaderboards tell her little about whether a model writes naturally or keeps a brand's voice over a long piece, so she looks at how a similar company decided.

AirOps, a startup that helps marketing teams create content for AI search, benchmarks models against its own internal quality framework. That framework weighs four things together: structure, accuracy, information gain and discoverability. According to Anthropic's case study of AirOps, Claude consistently scored highest on the dimensions that matter most for marketing content. CEO Alex Halliday singled out Claude Opus, without giving a version number: "Opus consistently outperformed on what matters for marketing: natural writing, instruction following, and voice consistency across long-form content." The result comes from AirOps' own benchmarking on marketing content.